### A reviewer says my Google host list in Claude Tag is incomplete

*In code review, a teammate flagged my Claude Tag service account credential because `allowed_hosts` has only `storage.googleapis.com`. He says the token exchange needs Google's token server on the list too. Is he right?*

He isn't. On a `gcp_service_account_key` credential in a Claude Tag Bundle, `allowed_hosts` names the hosts of the Google APIs that Claude calls. Google's token host doesn't need an entry. If Claude calls only Cloud Storage, `["storage.googleapis.com"]` is enough. When Claude starts calling another Google API, that API's host belongs on the list as well. Claude Tag handles getting the access token from Google and adding it to Claude's request. All of this is part of the Claude Tag API beta, which only Claude Enterprise organizations can use.